**Q: I've hand-coded moderation rules for years. How do the rules that Claude compiles from a policy differ from what I'd write myself?**

The Claude Cookbook guide "Content policy enforcement with Claude" makes that comparison against a hand-written compilation of the same synthetic ad policy, `rules.golden.json`. The compiled version (the pipeline uses Opus for compilation) typically covers the same clauses, but it often leans more on derived fields, meaning fields that a model judges at extraction time. For instance, it judges "has a responsible-drinking message" semantically instead of matching a brittle regex. That is arguably better, but it moves more of the surface onto model judgment. Since the rules are a JSON artifact, you can read them and review that trade-off yourself.